**A planning conversation: people at the console, code at the API**

Two engineers are preparing a rollout of Claude Models on Google Cloud (Anthropic managed), the Claude API operated by Anthropic and accessed through a Google Cloud project.

**Ana:** I saw a Google consent screen when I opened the Claude Console. Does our backend have to click through something similar?

**Ravi:** No. That screen applies to the Claude Console alone, and API and SDK calls from our own code aren't subject to it. To let the backend's service account call the API, we give it `roles/claude.user` on the project:

```bash
gcloud projects add-iam-policy-binding my-project-id \
  --member="serviceAccount:my-app@my-project-id.iam.gserviceaccount.com" \
  --role="roles/claude.user"
```

**Ana:** A contractor of ours never saw the screen at all.

**Ravi:** If they sign in with Workforce Identity Federation, that explains it. Those users don't get the consent screen.

**Ana:** Could anyone be turned away before reaching it?

**Ravi:** Yes. To Google, the Claude Console is a third-party app, so the **Unconfigured third-party apps** setting matters. Our Google Workspace or Cloud Identity administrator controls it in the Google Admin console, under **Security > Access and data control > API controls > Settings**. Unless it reads **Allow users to access any third-party apps**, Google can block people instead of presenting the consent screen.

**Ana:** How long does a block last?

**Ravi:** Until the administrator allows the app, a blocked person can't use the Claude Console. We should also ask whether the administrator restricts Google services, because in that case they might need to allow it too.